A nightly job at a publisher checks manuscripts for style errors. Its loop sometimes exits too early and sometimes never exits.

The job uses Claude Managed Agents (beta) with workflow runs, background executions of programs that run many agents. The loop should keep waiting on `requires_action`, and on `end_turn` while a run is open. It stops on `end_turn` with no open runs, or when the session terminates. With the Python SDK's open event `stream`:

```python
open_runs = {}
for event in stream:
    match event.type:
        case "workflow_run.created":
            open_runs[event.workflow_run_id] = event.name
        case "workflow_run.status_ended":
            open_runs.pop(event.workflow_run_id, None)
        case "session.status_idle":
            match event.stop_reason.type:
                case "end_turn":
                    if not open_runs:
                        break
                case "requires_action":
                    pass
                case _:
                    print(event.stop_reason.type)
                    break
        case "session.status_terminated":
            break
```

Other reasons, such as `budget_reached`, `retries_exhausted` or `refusal`, need your own handling. This loop stops on `retries_exhausted` even when the server is about to start a new turn. Tool-answering branches are omitted here.